A high school history teacher keeps her lesson decks in Google Slides and is tired of copying slide text into a chat window, reading Claude's suggestions, and then pasting the changes back by hand. She wants Claude to open the deck itself and make the edits there.

The Google Slides plugin in the Claude marketplace is built for this. It connects Google Slides to Claude so that Claude can read a user's presentations, edit them and add slides to them. The teacher finds the Google Slides listing at claude.com/marketplace/plugins/google-slides and selects "Add to Claude." After that, she links the presentation she wants worked on, since Claude works on presentations the user links to, and asks for the reading, edits or new slides she needs inside that deck.